The Smarter Drafter MCP is the link between Claude and a firm's document automation engine, the system that assembles documents from the firm's templates. As the Claude marketplace listing for Smarter Drafter describes it, this connection lets users draft client-ready and courtroom-ready documents through natural conversation. The user begins by describing the needed document in a prompt.